To add a CMEK external key config from Claude Platform on AWS, a developer builds the hostname from the AWS region instead of calling `api.anthropic.com`. The host starts with `aws-external-anthropic`, continues with the region, and ends with `api.aws`. Appending the Claude API path `/v1/organizations/external_keys` and sending a POST reaches the beta endpoint named Create External Key. In a shell where `AWS_REGION` is set, the address for curl is written as follows:

```bash
https://aws-external-anthropic.$AWS_REGION.api.aws/v1/organizations/external_keys
```